A product manager sits in back-to-back calls, and by Friday nobody remembers who agreed to do what. He wants one shared list and a nudge for the people who fall behind.

Anthropic's Claude product overview page describes this as a use case for product teams, titled "Keep up with meetings all day." Claude reads each meeting transcript, pulls action items and owners into one list, posts it for the team in Slack, and follows up on open items before the next meeting on Google Calendar.

The sample request asks Claude to "remind owners two days before the next meeting if their item's still open." In the demo, labeled "Opus High," Claude splits decisions from action items first, checks the week's meetings in Google Calendar, and posts the running list to #product-team in Slack.